**Limiting Claude Desktop to your organization on the network**

To confine Claude Desktop to your organization through the network, start at the firewall or secure web gateway and block inference endpoints that don't belong to your inference provider. Two hosts need different handling, because the app depends on them: `api.anthropic.com` and `claude.ai`. For these, limit access to your Claude organizations, and count your Enterprise Admin Console organization among them. The mechanism that scopes those two hosts to your organizations is called tenant restrictions.